**Tagging customer feedback with Claude. I need sentiment limited to three labels plus a couple of lists, as JSON. What should the prompt say?**

Name every key, and put its allowed values or type right beside it:

```text
Analyze this feedback and output in JSON format with keys: "sentiment" (positive/negative/neutral), "key_issues" (list), and "action_items" (list of dicts with "team" and "task").
```

The parentheses carry the detail. `"sentiment"` gets its three permitted values, `"key_issues"` is declared a list, and `"action_items"` is a list of dicts whose inner keys are `"team"` and `"task"`. Place the customer's feedback text after the instruction.

This is a prompting technique for consistency. For JSON that must follow a schema, Claude's structured outputs feature is the preferred choice, unless you need more flexibility than a schema allows.